**A colleague told me the rubric text on an Anthropic deployment has to be written in markdown for the grader to use it. Looking at it through Terraform, is that a requirement?**

Markdown is not required. In the Anthropic Terraform provider's `anthropic_beta_deployment` data source, the rubric that says how to grade an agent's outcome can be held as text in `initial_events.user_define_outcome.rubric.text.content`. That read-only string can be plain text or markdown, and the schema's description of it says "the grader treats it as freeform text." A rubric written as ordinary sentences is therefore a valid form, as is one written in markdown. The rubric may also be a file reference, in which case `rubric.file.file_id` holds the ID of the rubric file.